`/claude-api help me configure a customer-managed encryption key with Azure Key Vault` is a prompt that you enter in Claude Code to have it set up customer-managed encryption keys (CMEK) for you. The setup has three parts: creating a key in your Azure Key Vault, giving Anthropic access to that key, and putting the key to use in Claude Platform or Claude Enterprise.

```text
/claude-api help me configure a customer-managed encryption key with Azure Key Vault
```